**Decision Guide: Which URL and Credentials Update a Memory Store**

Updating a memory store, a named container for agent memories, is a POST to the beta Update a Memory Store endpoint. The host and the authentication depend on the platform you use to reach Claude.

**If you call the Claude API directly with an API key**, post to `https://api.anthropic.com/v1/memory_stores/$MEMORY_STORE_ID` and authenticate with `-H "Authorization: Bearer $ANTHROPIC_API_KEY"`.

**If you use Claude Platform on AWS**, post to `https://aws-external-anthropic.$AWS_REGION.api.aws/v1/memory_stores/$MEMORY_STORE_ID`. The curl request is signed with AWS credentials and names the workspace in a header:

```bash
--aws-sigv4 "aws:amz:$AWS_REGION:aws-external-anthropic" \
--user "$AWS_ACCESS_KEY_ID:$AWS_SECRET_ACCESS_KEY" \
-H "x-amz-security-token: $AWS_SESSION_TOKEN" \
-H "anthropic-workspace-id: $ANTHROPIC_AWS_WORKSPACE_ID"
```

**If you use Google Cloud (Anthropic managed)**, the project and workspace are part of the URL:

```
https://claude.googleapis.com/v1/projects/$ANTHROPIC_GOOGLE_CLOUD_PROJECT/locations/global/workspaces/$ANTHROPIC_GOOGLE_CLOUD_WORKSPACE_ID/invoke/v1/memory_stores/$MEMORY_STORE_ID
```

The bearer token comes from gcloud: `-H "Authorization: Bearer $(gcloud auth application-default print-access-token)"`.

**What stays the same.** Anthropic's examples for all three platforms send these headers:

```bash
-H 'Content-Type: application/json' \
-H 'anthropic-version: 2026-10-21' \
-H 'anthropic-beta: agent-memory-2026-07-22'
```

Each example also ends with a JSON body, shown as `-d '{}'`, which is where the fields to change belong.

The endpoint defines `anthropic-version`, `anthropic-beta` and `anthropic-workspace-id` as optional headers. Of the three examples, only the one for Claude Platform on AWS sends `anthropic-workspace-id`. The Google Cloud example carries its workspace ID in the path, and the direct Claude API example includes no workspace ID.